**Who reports the end when the work runs elsewhere?**

An animation studio boots a fresh virtual machine for every shot-breakdown session. The host process claims an item, starts the machine and immediately asks for the next item, long before the agent is finished.

In this design, the stop signal has to come from inside the machine. The work poller for self-hosted Claude Managed Agents (beta) posts a stop for each work item once the loop body finishes with it, unless `auto_stop` (TypeScript: `autoStop`; Go: `AutoStop`) is turned off. For a loop that launches a sandbox and moves on, set it to `False` in Python, `false` in TypeScript or `param.NewOpt(false)` in Go.

The worker in the sandbox must then post the stop when the session's work ends. Two ready-made options do so: `ant beta:worker run`, used as the sandbox entrypoint, and `handle_item()` (TypeScript: `handleItem()`; Go: `HandleItem()`).